**Q: Why did JAKALA pick Claude over the other frontier models it tried?**

Three factors decided it, according to Anthropic's case study on the Milan-based data and AI company, which does not say which Claude version was evaluated. JAKALA found that Claude reasoned well over the long, messy inputs typical of real client data. Its team saw markedly more consistent behavior in the multi-step, tool-calling workflows that production agents required. And Claude's safety and steerability posture met the bar set by regulated clients.

JAKALA's Marco Di Dio Roccazzella summed up the last point: "Claude refuses cleanly, asks for clarification rather than guessing, and is auditable in the way our regulated clients in banking, insurance, and telco genuinely require."